# Passing Claude Code CLI arguments in GitHub Actions

The Claude Code GitHub Action (`anthropics/claude-code-action`) runs Claude Code inside a repository's workflows. Its inputs are keys under `with:` in the workflow step, and one of them, `claude_args`, forwards options to the Claude Code command-line interface. Any Claude Code CLI argument is accepted there. All of the arguments share a single string:

```yaml
- uses: anthropics/claude-code-action@v1
  with:
    claude_args: "--max-turns 5 --model claude-sonnet-5 --mcp-config /path/to/config.json"
```

This excerpt leaves out the authentication inputs. The string carries three arguments, and each controls a different part of the run.

**`--max-turns 5`** caps the conversation at five turns. Runs consume GitHub Actions minutes as well as API tokens or subscription usage, so a turn limit is one way to bound how much work a single run does.

**`--model claude-sonnet-5`** chooses the model. When the flag is absent, Claude Code falls back to a default that depends on two things: your account type and the Claude Code version that the action installs. The installed version is not always the newest release, so the default follows that possibly older version.

**`--mcp-config /path/to/config.json`** points Claude Code at an MCP configuration. MCP is the Model Context Protocol, an open standard, and the flag's value is the path to the configuration.

These three are common choices. Other CLI flags go into the same string in the same way.